**Seeing which Compliance API keys are configured**

A list of the Compliance API keys set up for an organization hierarchy comes back with the Claude Compliance API's effective organization settings. The keys run from oldest to newest, sorted ascending by when each was created, and the secret value of a key never appears. The "Get effective organization settings" endpoint places this list in the `api_keys` field of its `SettingRetrieveResponse` object, as an array of objects.